**With programmatic tool calling, I see a `code_execution` call with no result next to a call to my tool. So the code hasn't started yet?**

It has already started. With programmatic tool calling on the Claude API, the client `tool_use` block comes from code running in the `code_execution` tool, not from Claude directly. Its `caller` field names the `code_execution` block that made the call. That code is paused, waiting for your results.

Send a user message holding only `tool_result` blocks, and also pass back the `id` from the response's `container` field. Doing so resumes the execution. This differs from a deferred server tool, which has the same response shape but starts only after your results arrive. The `code_execution` block's own result comes once the code completes, which can take more than one round of tool results.